**I thought `_state.json` was purely for declaring metrics. A colleague says it can fix my perf table and pricing too?**

Your colleague is right. In the `/claude-api build-eval` layout, `.claude/hillclimb/<flow>/_state.json` accepts two more settings besides `metrics`.

The `perf_fields` list declares the per-case fields you really measured. The full viewer's default perf columns are `latency_s`, `tool_calls`, `web_searches` and `usage`. If your runner skipped some of them, or your flow has different meaningful fields, declaring `perf_fields` makes the table show your measurements instead of zeros.

The `prices` map, shaped `prices: {model_id: {in, out}}`, covers models that are absent from the full viewer's built-in price table. The viewer derives `cost_usd` from each row's `model` and `usage`, and this map gives it prices for those models.